Push-to-talk mode is one of the two ways to talk in Claude's voice mode (beta). The user holds a button while speaking and releases it when done, which gives more control over when Claude listens. It is the better choice than the default hands-free mode in noisy environments such as busy streets, crowded rooms, or places where other people are talking nearby. It also helps when Claude has trouble distinguishing the user's voice from background sounds.